**When a project still enables a plugin you are removing**

A plugin can remain enabled by a project's `.claude/settings.json` even when a Claude Code user tries to remove it. Starting with Claude Code 2.1.359 (January 5, 2027), the user was told about this situation and shown how to turn the plugin off for themselves only. The notice comes from the uninstall command, `claude plugin uninstall`.